**Our photos already carry Content Credentials. When I upload one for Claude to analyze, does Anthropic overwrite or strip them?**

Neither happens to the upload. A file that you send through the Files API on the Claude API is stored as-is, and any Content Credentials (C2PA provenance manifests in the metadata) that it already has are kept with it. In the Python SDK:

```python
file_object = client.files.upload(file=Path("photo.jpg"))
```

The stored `photo.jpg` is the file you sent, existing credential included.

Anthropic's own signing concerns a different set of files: the supported image, video, and audio files that Claude produces in the code execution sandbox, which carry a credential when you download them through the Files API.